After `registration_pending` (files stored, skills not fully registered with claude.ai), the Claude Plugins API remedy is one more upload of the same files, even with `x-should-retry: false` or a scan still `processing`. Following Create a plugin, upload them as a version of `details.plugin_id`, since a second create returns `409 plugin_name_taken`. Following Create a version, which was stored as `details.plugin_version_id`, resend the request once any `retry-after` wait has passed. The added identical version is normally served at once, so content scanning can take the plugin away from members.